**Decision guide: which command brings Claude Code's Remote Control back?**

After a login or account problem interrupts Remote Control, the right command depends on where the message appeared and how it ends.

**The message is in a Claude Code session and asks for `/login` because the login couldn't be refreshed.** Claude Code gives the reason in a warning and in a transcript line starting with `Remote Control disconnected`, with the cause in the middle. Your local session continues without Remote Control.

- If the line ends with `run /login to restore Remote Control`, run `/login` only. Claude Code reconnects on its own once you're signed in.
- With any other ending, run `/login` and follow it with `/remote-control`.

**The line says `signed-in claude.ai account or organization changed on this machine`.** Decide which account you want.

- For the current account in a terminal session, run `/remote-control` to start a new Remote Control session.
- For the current account in VS Code, run `/remote-control` in a new conversation.
- For the previous account or organization, run `/login`, sign in to it again, then run `/remote-control`.

After restarting under the current account in the terminal, sending a message may bring up the "This session belongs to another account" dialog. Remote Control switches off again in that case. Answer the dialog in the terminal, then repeat `/remote-control`.

**The message is in the terminal running the `claude remote-control` server and begins `Remote Control could not renew this computer's connection`.** If it tells you to run `claude /login`, do that in another terminal on the machine running the server, and sign in there with your claude.ai account.